**Q: I'm setting up my first agent with Claude Managed Agents and saw I can lock it to US infrastructure. Will that change what I pay for its sessions?**

It will. In Claude Managed Agents, you pin the geography that serves model requests by setting `inference_geo` in the agent's model configuration. When that pin is `"us"`, model requests in sessions running the agent are priced at 1.1x the standard rate. This is the same multiplier charged for US-only inference on Messages API requests to Claude 4.6 and later models, the models that support `inference_geo`.

The pin can be overridden per session at session creation. An agent with no pin follows the workspace's default inference geo on each request.